A corporate trainer complains that her remote sessions feel passive, and she asks Omar, the developer, for thumbs-up reactions, quick votes, a shared drawing board, documents in the call and a themed scene. The Zoom plugin's guide to the Zoom Windows Meeting SDK places all of these among the Windows-only features, each reached directly from `IMeetingService`.

Omar gets emoji reactions from `GetMeetingEmojiReactionController()` and polling from `GetMeetingPollingController()`. The whiteboard comes from `GetMeetingWhiteboardController()`, while in-meeting docs come from `GetMeetingDocsController()`. Immersive view is reached through `GetMeetingImmersiveController()`, which returns an `ICustomImmersiveController`.

These are Level 2 controllers, meant for use after joining a meeting, and they return `nullptr` outside one. Code shared with macOS or Linux builds needs `#if defined(WIN32)` guards around them.